**Why fast failures don't flatter latency in MCP Inspector load tests**

A struggling server that rejects calls immediately would look quick if those rejections were averaged in with the real responses. The MCP Inspector avoids this by timing every call on the client, in milliseconds, and sorting the timings into two groups in the load-test summary. Timings of calls that succeeded go into `latencyMs`, and timings of calls that failed go into `errorLatencyMs`. Scripts that read the summary should allow for `null`, which is the value either field takes when no call fell into its group.